**Any real numbers for output tokens at each Claude effort level? I want a rough feel before I run my own test.**

Anthropic ran one prompt through all five levels of effort, the Claude API setting for token spend per response. The prompt asked for a recommendation in under 200 words, and these ranges cover three runs on Claude Opus 5.5:

| Effort level | Output tokens |
| --- | --- |
| `low` | 468–495 |
| `medium` | 540–569 |
| `high` | 450–578 |
| `xhigh` | 655–722 |
| `max` | 3,352–6,835 |

Four levels stayed at or under 722 tokens, while `max` reached the thousands. Your own counts will depend on which prompt and model you use.